A retail chain's screening service blocks the "Store Leads" team from sending Claude draft price lists. After a reorganization the team becomes "Shift Managers", and the block silently stops working. Meanwhile, a rule for "Operations" affects people in a second region whom nobody meant to cover.

Both symptoms come from how Inference hooks report membership. With this Claude Enterprise feature, Anthropic posts each governed request to the organization's AI security server, which answers allow or deny. The request's `actor.groups` field identifies each group by its `name`, and those names are neither unique nor permanent.

Two groups can share a name, so a rule matching "Operations" applies to every group called that. A name can also change, and a rule on "Store Leads" stops applying once the group is renamed. The retailer's developer updates that rule to the new name and checks each matched name for duplicates.